**I'm new to Claude's organization analytics. What can I actually filter artifact activity by? My first guess at a filter name came back as a 400.**

A 400 is what the Claude API's Get Artifact Activity endpoint (`GET /v1/organizations/analytics/artifacts`) returns for an unsupported filter dimension. It supports five, each passed as `filter[]=dimension:value`:

- `artifact_type` takes a canonical artifact MIME type such as `text/markdown`, or `other`.
- `is_shared` takes `true` or `false`.
- `product` takes a surface that creates artifacts, such as `chat` or `claude_code`.
- `rbac_group_id` takes a tagged group id (`rbac_group_...`) or a bare group UUID.
- `user_id` takes a tagged user id (`user_...`), as emitted in responses.

For example, `filter[]=artifact_type:text/markdown` limits the results to Markdown artifacts.